Anthropic's Enterprise AI Transformation Guide describes Claude as integrated throughout the company's operations. According to the guide, teams ranging from Engineering to People Operations use Claude to build agents that work across long time horizons, manage in-depth knowledge bases and tackle function-specific tasks. The guide says these different agents rest on the same core agentic building blocks.